Two models that had launched on June 9, 2026 became accessible again on July 1, 2026, when Anthropic restored access to them on the Claude Platform. At launch, one was open to all customers and the other was offered to Project Glasswing participants. Those models were Claude Fable 5 (`claude-fable-5`) and Claude Mythos 5 (`claude-mythos-5`), respectively.